Fullness decides how a tile, meaning a block of hashes or entries, from the beta Access Transparency transparency log may be cached. A completed tile never changes again, whereas an incomplete one is replaced by a newer version as more events join the tree. The Compliance API signals the difference in a response header: `Cache-Control: private, max-age=604800, immutable` for full tiles and `Cache-Control: private, no-store` for partial ones.